**Q: Is there an official description of the roles people hold in the Model Context Protocol project, and who decides when it changes?**

There is. The MCP Contributor Ladder lays out six roles: Contributor, Member, Maintainer, Core Maintainer, Lead Maintainer and Community Moderator. For each one it says what you need in order to hold it, what it gives you, and how someone moves from one role to another. The ladder came into force through SEP-2148, where SEP stands for Specification Enhancement Proposal. Changes to it also go through the proposal system, specifically by way of a Process SEP.